**`max_tokens` capped at 16 in `drop_block_probe.py`**

`max_tokens` is capped at 16 by default in `drop_block_probe.py`, the Python script that replays captured Claude API requests to test preserved thinking on models such as Claude Fable 5.2. Preserved thinking checks replayed thinking blocks against the earlier conversation, and that verdict is decided before the first output token, so long output adds nothing. Every replayed `/v1/messages` request is still billed. Estimate the spend as the number of requests times their input size at current rates.